**A friend's Claude Tag Slack page says "Respond in channels", but mine says "Respond in all channels". Am I looking at a different screen?**

It's the same **Slack** page in a different layout. **Respond in channels** is the Team plan's single switch for the channels of every connected workspace. You see **Respond in all channels** in two cases: your organization is on the Enterprise plan, or it's a Team organization whose Slack configuration can't be expressed as one on-or-off choice. A channel switched off on its own page is one example of such a configuration.

In your layout, every workspace page and channel page also has its own enable switch for turning Claude on or off there, plus its own **Claude Tag version** setting.